**My Security posture worker keeps hitting 429s and retrying fast. Could that be slowing our other Compliance API jobs?**

Yes. The Security posture endpoint has its own lower limit, keyed to your parent organization, and a request meets it after the shared limit (600 requests per minute per parent organization) has let the request through. A call that the endpoint's own limit refuses has therefore already used one request of the shared budget, which your other jobs draw on too. Honor `retry-after` rather than resending immediately. When you read the `anthropic-ratelimit-requests-*` headers on these responses, remember that they describe the limit that refused the request. If nothing refused it, they describe whichever limit has fewer requests left, which may be either one.